Now and then, a Java garden-planning app fails to turn Claude's planting calendar into its `Calendar` object. The developer is about to add code that saves every raw reply, just to see what the failing ones contained.

That capture step isn't needed for diagnosis. With structured outputs, Claude returns JSON following a schema, and the Claude Java SDK converts the JSON into an instance of your class. If an error occurs during that conversion, the error message includes the JSON response, so the developer can read the failing content straight from the message.

The same behavior calls for care with logs, since logging the error also logs the response. If a JSON response might contain sensitive information, avoid logging it directly, or redact any sensitive details from the error message before it is written out.